**Worked example: reporting an incomplete Observation**

Suppose a FHIR R4 test server receives a vital-signs Observation that has a `category` of `vital-signs` from `http://terminology.hl7.org/CodeSystem/observation-category`, a `subject` reference to the patient, an `effectiveDateTime` and a `valueQuantity`. It has neither `status` nor `code`. The resource examples reference in the `fhir-developer` skill, part of Anthropic's experimental Claude for Healthcare plugin (not validated for clinical use), supplies the pieces for the reply.

First, find what is wrong. The reference lists `status` and `code` as the two required elements of an Observation, so both requirements are unmet.

Second, pick the response resource. According to the reference, OperationOutcome is used for all error responses. It holds an `issue` array, and each entry has a `severity`, a `code` and a `diagnostics` message.

Third, choose the values. The listed severities are `fatal`, `error`, `warning` and `information`. The listed codes are `invalid`, `required`, `value`, `not-found`, `conflict`, `exception`, `processing`, `security` and `business-rule`. For missing mandatory elements, the reference's sample pairs severity `error` with code `required`.

Fourth, write one entry per problem. A single OperationOutcome can carry both, and each entry names the offending element in an `expression` array:

```json
{
  "resourceType": "OperationOutcome",
  "issue": [
    {"severity": "error", "code": "required", "diagnostics": "Observation.status is required", "expression": ["Observation.status"]},
    {"severity": "error", "code": "required", "diagnostics": "Observation.code is required", "expression": ["Observation.code"]}
  ]
}
```

A request for a resource that does not exist gets the same structure with one issue: severity `error`, code `not-found`, and diagnostics such as "Patient/999 not found".